Sharing a parent organization is not a path along which activity recording travels. When one Claude Console organization on Claude Platform on AWS gets access to Enterprise Frontier Safeguards (EFS, in beta), its parent and its sibling organizations under that parent don't inherit the recording. A link to the accepting organization's Verification Portal profile is what extends it to other eligible organizations. The recording feature in both cases is the Compliance API.